**A coding agent condenses its own transcript**

Halfway through a refactor, an application swaps dozens of early messages for a short recap and calls the Claude API again. The tokens used by those deleted messages are now unknown to the server, so the advisory token allowance Claude is pacing against would go back to its full `total`. To keep the count running from where it stood, the next request states how much is left. That figure goes in `remaining`, an optional field of `task_budget` inside `output_config`. Task budgets are in beta and need the `task-budgets-2026-03-13` header.